**Q: Can I just type "ok" after the counterparty memo and get my cease-and-desist draft?**

The `/ip-legal:cease-desist` skill in Anthropic's claude-for-legal repository is written to resist that. It tells Claude not to proceed to Step 6, the draft, until the user has engaged with the counterparty diligence block, the memo on who the recipient is and what risk it poses. The skill regards a blank "ok" as worse than no confirmation. Claude is instructed to push back with: "Before I draft — anything in the diligence that changes the calculus? Size, prior litigation, their counsel, relationship?" Expect to address those points before the letter is drafted.